The support console of a tutoring app shows what its agents are doing on Claude Managed Agents, Anthropic's managed agent harness in beta. Today it downloads every session and every event, then throws most of them away in its own code. Investigating one complaint from yesterday afternoon means scanning the whole history.

The API can narrow these lists itself. Claude Managed Agents gained additional filtering and sorting options on May 6, 2026, and three filters apply here. Sessions can be filtered by status, so the console asks only for those in the state it displays. Events can be filtered by type, which leaves out kinds the support staff don't read. Events can also be filtered by creation time, which lets the developer focus on the afternoon in question.